**When QuickBooks figures contradict each other**

An employee count and a "no employees" flag can arrive together for one company in Intuit QuickBooks: `qbo_payroll_get_employees` gives a `total_count` while `qbo_payroll_get_company_payroll_readiness` may say `has_employees: false`. Anthropic's small-business plugin has Claude check the two, state the two, and hold off staging as long as readiness reports not ready. A similar mismatch affects profit and loss, where the summary fields `totalExpenses`, `grossProfit` and `grossProfitMargin` show 0 / 100% and the figures to use are in the rows and `monthlyBreakdown`. That response comes from `profit_loss_quickbooks_account`.